Changing which GitHub repositories or which plugins an Access bundle contains can be done through an API call in a Claude Enterprise organization. The same is true for looking up what the bundle currently holds. The supported operations are read and replace, the endpoints are still in beta, and requests carry the `experimental-claude-tag-2026-10-21` beta header. All of these endpoints are part of the Claude Tag API.